**Before I open a migration branch: is there anything that could rule out leaving Vertex AI for Claude Models on Google Cloud (Anthropic managed)? I'd rather find out now than halfway through.**

Settle data location first. Vertex AI, which Google operates, has regional and multi-region endpoints, and neither kind has a match on the Anthropic-managed platform. Its location setting, `ANTHROPIC_GOOGLE_CLOUD_LOCATION`, defaults to `global` and stays there.

What the platform does offer is US-only inference, requested in the request body instead of through the endpoint:

```json
"inference_geo": "us"
```

That field has to be set on each request that should run US-only. So list the Vertex AI endpoints you call today, find out whether anything depends on where they are, and decide whether `global` or per-request US-only inference covers it before changing code.